"More detail = fewer clarifying questions" is the reason given for writing a specific request to the `/feature-dev` command. Skipping phases is discouraged on the grounds that every phase has a purpose and rests on the one before it, and the agents' outputs are described as worth reviewing for what they reveal about the codebase. These tips are from the README of Anthropic's Feature Development Plugin (feature-dev) for Claude Code.